**How to rename a memory in a Claude API memory store (beta)**

A memory is a text document stored at a path in a memory store. Renaming one means sending a new `path` to the Update a Memory endpoint.

1. Find the memory's ID (`mem_...`) and its store's ID (`memstore_...`). The API addresses a memory by ID for retrieval, updates and deletion.

2. Choose a valid new path. It has to begin with `/` and contain between 1 and 20 segments, none of which may be empty, `.` or `..`. The pattern is `^(/[^/ ]+)+$`, and the minimum length is 2. The upper limit is 1,024 bytes, and the text must be in Unicode Normalization Form C. Control characters, format characters, U+2028 (line separator) and U+2029 (paragraph separator) are not allowed. Case matters, so `/Notes/plan` and `/notes/plan` are different paths.

3. Send the request with the beta header `agent-memory-2026-07-22`, putting only `path` in the body so that the text is untouched:

```bash
curl https://api.anthropic.com/v1/memory_stores/$MEMORY_STORE_ID/memories/$MEMORY_ID \
    -H 'Content-Type: application/json' \
    -H 'anthropic-version: 2026-10-21' \
    -H 'anthropic-beta: agent-memory-2026-07-22' \
    -H "Authorization: Bearer $ANTHROPIC_API_KEY" \
    -d '{"path": "/projects/garden/plan"}'
```

The endpoint also accepts an optional `anthropic-workspace-id` header.

4. Keep using the same ID afterward. A rename leaves the memory's `id` as it was, so any `mem_...` value that your application saved still refers to the same document at its new path.

For later updates that should not rename the memory, leave `path` out of the body, and the memory stays at its current path.